**How to adjust or disable idle compaction in Claude Code**

When a long conversation sits idle in the terminal, Claude Code compacts it, meaning that it summarizes it, before the prompt cache runs out. The purpose is to spare your next message from reprocessing the whole conversation. Two controls let you change this behavior, which is known as idle compaction.

**Step 1: Check the version.** Both controls need Claude Code 2.1.290 or later, so confirm that you are on such a release before using either one.

**Step 2: Decide what to change.** One control alters which conversations are large enough to qualify. The other stops the feature altogether.

**Step 3a: Move the size minimum.** Idle compaction applies to conversations of 200K tokens or more. The variable `CLAUDE_CODE_IDLE_COMPACT_MIN_TOKENS` moves that 200K-token minimum. Use it when you want to keep the feature but have it begin at a different conversation size.

**Step 3b: Switch the feature off.** Set `idleCompaction` to `false` in `settings.json`:

```json
{
  "idleCompaction": false
}
```

Choose this when you don't want Claude Code to summarize a conversation while you are away from it.

The two controls take different forms and are easy to tell apart by name. The size control is the uppercase variable `CLAUDE_CODE_IDLE_COMPACT_MIN_TOKENS`, while the off switch is the camel-case key `idleCompaction`, which belongs in `settings.json`.